A written description can serve as the starting point for a complete Lens, and conversation can be the way its scene objects, components, and assets get changed. Both abilities appear among the key features claimed in the Claude marketplace listing for the Lens Studio AI extension, an agentic AI system aimed at Lenses for Snapchat and Spectacles.